**Q: How many event types do I really have to handle for a basic `ant` chat loop with a Claude Managed Agents session?**

Four types in three `case` branches are enough for interactive use. This assumes the stream on `$stream` was opened with `--transform '{type,text:content.#(type=="text").text,err:error.message}' --format jsonl`, on `ant` 2.14.1 or later with `jq`:

```sh
while IFS= read -r -u "$stream" event; do
  case $(jq -r .type <<<"$event") in
    session.status_idle|session.status_terminated) break ;;
    session.error) printf '\n[Error: %s]\n' "$(jq -r '.err // "unknown"' <<<"$event")" ;;
    agent.message) jq -r '.text // empty' <<<"$event" ;;
  esac
done
```

The two status events end the loop. `session.error` prints the message, or `unknown` when there is none, and reading continues because the session may retry. `agent.message` prints the text, or nothing if it has none. One caution: the first idle event may mean the session is waiting on you.